A developer maintaining a mobile banking app uses Claude Code for a long refactor. She keeps a text file of ordered steps and pastes them in one at a time, and she wants a better way to run long jobs.

The May 28, 2026 Claude Code updates include three relevant changes. Workflows, available as a research preview, let her define and run multistep agentic plans, which is the job her text file was doing. Auto mode was expanded to more users for long-running tasks, so it may now be available to her.

The third change depends on her plan. Max plan users default to fast mode on Claude Opus 4.8 in Claude Code. Fast mode is the research preview option for significantly faster output token generation, so on a Max plan it is her default with Claude Opus 4.8.